**Obtaining public keys for Access Transparency checkpoints**

Verifying a signed checkpoint from the beta Access Transparency transparency log requires the log's public keys, which Anthropic's Compliance API serves as JSON in this shape:

```json
{
  "type": "transparency_log_keys",
  "origin": "axt.anthropic.com/25f6429a-3293-49bf-afed-cb312911554b",
  "log_keys": [
    {
      "verifier_key": "axt.anthropic.com/25f6429a-3293-49bf-afed-cb312911554b+<key_hash>+<base64 key>",
      "key_hash": "<8 lowercase hex digits>",
      "fingerprint": "<64 lowercase hex digits>",
      "algorithm": "ecdsa_p256_sha256",
      "public_key": "<base64 DER SubjectPublicKeyInfo>"
    }
  ]
}
```

The `type` value never varies. A verifier does not use the returned `origin` as its reference; it builds `axt.anthropic.com/<organization UUID>` on its own and checks checkpoints against that. Sending the `x-api-key` and `anthropic-version` headers to `GET /v1/compliance/transparency_log/keys` produces this verifier key set.